The Mixpanel connector's listing in the Claude marketplace describes Mixpanel as persistent context for Claude. According to that listing, this lets Claude reason about a user's product data alongside their code, documents and decisions, and it can do so across any conversation. The product data in question is the user's own Mixpanel data.